The `.env` file is where the Claude Cookbook notebook on memory and context management keeps your Anthropic API key. It must sit in the notebook's directory. Create it by copying the example file, then edit the copy and add a key obtained from https://console.anthropic.com/.

```bash
cp .env.example .env
```

The Python code picks up the file's environment variables through `load_dotenv()`, a function from the `python-dotenv` package.

```python
from dotenv import load_dotenv

load_dotenv()
```